**Meeting.ai connector for Claude: how many tools, and are they all meeting tools?**

There are 17 tools, and meeting tools make up only 10 of them. The tool names in the Meeting.ai connector sort into four groups by prefix. The meetings group is the largest, with 10 tools whose names start with `meetings_`, such as `meetings_search`. The drive group has 3 tools, among them `drive_search`. Contacts accounts for 2 tools, including `contacts_search`, and workspace accounts for the remaining 2, including `workspace_list`. Together, 10 meetings tools, 3 drive tools, 2 contacts tools and 2 workspace tools give the total of 17.